`com.anthropic.models.beta.messages.batches` is the Claude Java SDK package that holds the params classes for beta Message Batches, meaning batches of Messages API requests sent through `client.beta().messages().batches()`. Params classes describe the input of a call. In this package they keep the names of their non-beta counterparts, `BatchCreateParams` and `BatchResultsParams`, and carry no `Beta` prefix.

```java
import com.anthropic.models.beta.messages.batches.BatchCreateParams;
import com.anthropic.models.beta.messages.batches.BatchResultsParams;
```